**Managing a service account's membership in a workspace**

Making a service account a member of a workspace through the Claude API beta takes a `POST` to `/v1/organizations/workspaces/{workspace_id}/service_accounts`, and a `GET` there lists such members. For one of them, append its ID: `/v1/organizations/workspaces/{workspace_id}/service_accounts/{service_account_id}` accepts `GET` to retrieve, `POST` to update and `DELETE` to delete. An Admin API key will not work for any of these five calls, since each needs an OAuth access token carrying the `org:admin` scope. The beta reference names them List Service Account Workspace Members and Create, Get, Update and Delete Service Account Workspace Member.